The security approval dialog in the Claude Code CLI appears before sensitive Claude apps gateway policy settings are applied, because they arrive over the network. Settings that trigger it include `hooks`; `env` variables such as proxy, base-URL, and the `OTEL_EXPORTER_OTLP_ENDPOINT` value pushed by the gateway's telemetry settings; shell-execution settings like `apiKeyHelper` and `statusLine`; `sandbox.bwrapPath`, `sandbox.socatPath`, and `sandbox.ripgrep`; and sandbox settings that intercept traffic, inject credentials, or weaken isolation, such as `sandbox.network.tlsTerminate` and the proxy port settings.